Overnight, the eval for a Claude-powered podcast show-notes generator ran 100 cases. Twelve stopped on an expired credential or a timeout before any notes were produced. The developer's summary script counts them as failures, and she starts drafting prompt changes to win them back.

No prompt edit applies to these cases. The Claude API hill-climbing workflow (`/claude-api hillclimb`) places them in the "harness / infra" bucket, where the harness is the machinery that runs the eval. The tell is that the case errored before the model produced a scorable output, for example through an auth failure, a timeout, a rate limit or a problem in environment setup. The remedy is to fix the harness and, until that is done, to exclude errored cases from the denominator. Her pass rate is therefore computed over the 88 cases that reached a scorable output.